**Q: Computer use isn't available in Claude Desktop on my macOS 13 MacBook. How do I turn it back on?**

You can't on that operating system. Claude Desktop v2.19675.0 (2026-10-01) removed computer use on macOS 13 and earlier, because the screenshots it needs could never be taken on those versions. Computer use on a Mac requires macOS 14 or later, so the fix is to upgrade macOS rather than to change an app setting. The same release also changed the Computer use section in Settings: it stays visible when the feature is unavailable and explains why. Check there first whenever computer use seems to be missing.